**The request that never left**

At a property-management firm, Hannah wrote Java code to have Claude tidy up apartment listings. It compiles and runs without errors, yet no reply ever arrives. She had described the request and called `.build()`, expecting that step to contact Claude.

In the Anthropic SDK for Java, which provides access to the Claude API, building the parameters and sending them are separate steps. The sending step is `client.messages().create(params)`, which takes a `MessageCreateParams` object and returns a `Message`:

```java
AnthropicClient client = AnthropicOkHttpClient.fromEnv();

MessageCreateParams params = MessageCreateParams.builder()
    .maxTokens(1024L)
    .addUserMessage("Hello, Claude")
    .model(Model.CLAUDE_OPUS_5_6)
    .build();
Message message = client.messages().create(params);
```

Hannah was missing the last line. The `client` in it is an `AnthropicClient`, configured by `fromEnv()` from the `ANTHROPIC_API_KEY` environment variable.